**Glossary: seven labels in a Claude API latency search**

A measured latency search weighs many speed changes to a Claude API workload against each other on an eval, the project's quality test for that workload. Its report uses two vocabularies. Statuses describe levers (the changes considered) in the options table, and tags describe diffs (the code edits handed back).

**Statuses.** The Status column accepts exactly four values.

- *kept*: one of the three verdicts for a lever that was tried.
- *dropped*: a second verdict for a lever that was tried.
- *can't tell*: the third, for a tried lever that earned neither of the others.
- *not tried*: the lever was looked at but never run. This value is incomplete alone and must carry its reason, such as "already in the baseline" or "needs an eval".

**Tags.** A diff's tag is derived from the status plus one further question: has the change met the eval?

- *measured*: the status is kept, dropped or can't tell, and the change has met the eval. Winning plays no part, so a dropped change that went through the eval is as "measured" as a kept one.
- *quality not checked*: the status is kept, dropped or can't tell, but the eval has not yet seen the change. Even a kept change wears this tag until it does.
- *proposed*: the status is not tried, whichever reason is attached.

**Usage note.** Status and tag answer different questions. The status gives the verdict on a lever, while the tag tells a reader what evidence stands behind the diff. That is why three statuses share two possible tags and the fourth has only one.